**Installation settings for organization-owned Plugins in the Claude API**

An organization-owned Plugin has installation settings, and those settings say which members the Plugin is for. The Claude API exposes them as the Installation Settings resource, part of its organization plugin endpoints. The resource has three endpoints, one to list, one to set and one to remove, and all three live under the same base path:

```
/v1/organizations/plugins/{plugin_id}/installation_settings
```

Reading the settings is done with List Plugin Installation Settings, a `GET` request to that base path with nothing added after it:

```
GET /v1/organizations/plugins/{plugin_id}/installation_settings
```

The response lists the installation settings of the organization-owned Plugin, ordered by creation time with the most recently created setting first.

Writing a setting uses a longer path. Set Plugin Installation Setting is a `POST` request that adds a `{target}` segment to the end:

```
POST /v1/organizations/plugins/{plugin_id}/installation_settings/{target}
```

This one endpoint covers both putting a setting in place and changing it. Its scope is either the whole organization or one RBAC Group. The list endpoint therefore deals with a Plugin's installation settings as a set, while the set endpoint deals with a single setting at one of those two scopes. The third endpoint of the resource handles removal.